**Q: In a `tunnel_token_rotated` activity from the Compliance API, I assumed `tunnel_token_id` was the token being retired. My records don't line up. Did I get it backwards?**

You did. The `tunnel_token_rotated` type, returned by `GET /v1/compliance/activities`, marks the rotation of an MCP tunnel's Cloudflare connector secret, and its `tunnel_token_id` identifies the token that was just issued. The old token stops being valid as a result of the rotation, but this activity does not include its id. Update your logic to treat the value as the new token, and don't expect the rotation entry to tell you which token was replaced.